**Q: I run Claude Code in Linux on my Windows machine through WSL, so I figured sandboxing was covered. Why does `/sandbox` say `Sandboxing needs WSL2`?**

Having WSL isn't sufficient, because the version matters. The fix for this error from Claude Code's `/sandbox` command, which manages Bash sandboxing settings, is to move your Linux distribution from WSL1 to WSL2. In PowerShell, list your distributions to find the name of yours:

```powershell
wsl -l -v
```

Next, convert it, replacing `<distribution>` with that name:

```powershell
wsl --set-version <distribution> 2
```

On WSL2, as on Linux, Bash sandboxing also depends on the `bubblewrap` and `socat` packages, so install them if they're missing.